**Picking a Sonnet model to continue Opus 5.5 work**

To hand a conversation from Claude Opus 5.5 or Claude Opus 5 to a Sonnet model and keep the earlier reasoning, send it to Claude Sonnet 5.6. Claude Sonnet 5.5 can't read those thinking blocks, and neither can Claude Haiku 5.5. Other destinations that keep them are Claude Opus 5.6, Opus 5.5, Fable 5.2, Mythos 5.2, Fable 5.1, and Mythos 5.1. Which blocks a model can use is determined by preserved thinking.